**Q: Which Compliance API endpoint would let a script confirm things like SSO enforcement and session length? And does the person running it need to be a Console admin?**

Use Get effective organization settings, `GET /v1/compliance/organizations/{org_uuid}/settings`. It is meant for attesting that one linked organization's controls match the baseline you have documented. The controls you can check this way include:

- Retention windows
- Content redaction
- Single sign-on enforcement
- The IP allowlist
- Session-duration controls

Administrator Console access is not needed. The script authenticates with a Compliance Access Key that carries the `read:compliance_org_data` scope, reads the values in force, and compares them with your baseline. The rows returned vary by organization, so a setting that is absent means the organization's administrators cannot control it, not that it is off.